**Building `tool_result` from a text editor `tool_use` block (Python SDK)**

`tool_result` is the dictionary that carries a handler's output back to Claude when using the Claude API text editor tool. It is assembled while walking through the response:

```python
for content in response.content:
    if content.type == "tool_use":
        result = handle_editor_tool(content)

        tool_result = {
            "type": "tool_result",
            "tool_use_id": content.id,
            "content": result,
        }
```

`handle_editor_tool` is the developer's own function for running `view`, `str_replace`, `create` and `insert`. It receives the entire `tool_use` block, and the block's `id` is copied into `tool_use_id`.